# Postmortem: one customer, several Claude Platform user profiles

This is an illustrative incident review. A user profile is the record that lets Anthropic attribute Claude API traffic to one end customer, and its ID starts with `uprof_`.

**What happened.** A service ran this Python SDK call at startup, once per instance and once per workspace:

```python
client = anthropic.Anthropic()

profile = client.user_profiles.create(
    access_type="passthrough",
    external_user_details={"reference_id": "cust-8f2a1c", "country": "US"},
)
```

The customer ended up with many user profiles, and its requests carried different IDs.

**Wrong assumption 1: the call finds an existing record.** The author expected a matching `reference_id` to return the earlier profile. `POST /v1/user_profiles` isn't idempotent, so each call makes a new user profile regardless of any match. The `reference_id` field holds your own stable identifier for the end customer, and the API doesn't require it to be unique.

**Wrong assumption 2: each workspace needs its own profile.** A user profile belongs to the organization as a whole. The same ID is valid on requests sent through any of the organization's workspaces, so creating one per workspace is a mistake. One exception exists: a workspace that already has a different user profile attached. That attachment can be neither replaced nor removed.

**Checked and found correct.** The `country` value described where the end customer is, which is what the field is for. It isn't meant to hold the country of the organization making the call.

**Fixes.**

1. The create call moved to customer onboarding, a common place for it, because the profile has to exist before the first request that carries its ID.
2. The returned `id` is now saved on the customer record.
3. Service instances read the saved ID and reuse it rather than creating their own.